**The `claude ultrareview` subcommand with `--post`**

`claude ultrareview` is the subcommand that runs ultrareview, Claude Code's research preview cloud code review, non-interactively. Run with `--post`, it publishes the findings as a comment on the `github.com` pull request under review without prompting you, because Claude Code treats running the subcommand with that flag as your consent. Posting needs v2.1.227 or later. The following command is not a substitute, since Claude Code exits before any findings arrive and therefore posts nothing:

```text
claude -p '/code-review ultra'
```